**Q: I don't know which Claude Academy course to begin with. Can Claude itself suggest ones that fit my way of working?**

It can, once you install the Claude Academy Skill. According to Anthropic's August 20, 2026 post on Claude Academy, its AI education offering, installing that skill lets Claude recommend courses or learning paths from Claude Academy based on how you work. The post lists this alongside another way of getting suggestions: the course recommendations in Claude Academy that are based on your areas of interest and the learning you have already completed.